**Q: Gusto holds Social Security numbers and bank details. Those stay out of the run sheet Claude makes, correct?**

Correct, by the instructions in the payroll-prep skill of Anthropic's small-business plugin. The skill notes that the data payloads returned by Gusto and QuickBooks Payroll carry employees' SSNs, dates of birth, home addresses and bank or card numbers. It tells Claude to read past those fields and not to reproduce them in the run sheet, in the chat or in any rendered page. The skill points to a shared file, `../../shared/personal-data.md`, for this rule. The run sheet presents hours by type, gross pay and anomaly flags for each person, followed by the totals.